SharedArrayBuffer is covered in the Zoom Video SDK for Web reference that ships with the partner-built Zoom plugin in the anthropics/knowledge-work-plugins repository. For optimal performance, the reference recommends configuring two headers on the server:

```
Cross-Origin-Opener-Policy: same-origin
Cross-Origin-Embedder-Policy: require-corp
```

It also notes that SharedArrayBuffer is elective as of SDK v1.11.2, meaning it is not strictly required. The headers are therefore presented as a performance recommendation.